For a plant nursery's wholesale ordering system, the goal is that a first-time buyer who picks **Continue with Claude** while adding the connector never meets a password box.

Signing in with Claude, in beta and subject to change, supports this through `idp_hint=claude`, the parameter that this choice adds to Claude's request to the nursery's authorization server. When the buyer is logged out and the parameter is present, the server has two options. It can send its sign-in request right away, which redirects to Claude's approval page. Or it can first show an optional page with one button that uses an allowed phrase.

Either way, the server acts on the parameter only once for each saved request. That rule keeps the buyer from getting stuck in a redirect loop.